Marketing, finance and engineering at a solar-panel installer all use Claude Enterprise, and the IT lead has drafted a plan with a separate AWS KMS key for each department, replaced as teams reorganize.

Claude Enterprise doesn't work that way. A customer-managed encryption key (CMEK) there covers the whole organization, and only one key can be added. The choice is also final: once added, the key can't be removed from the organization or replaced. If someone deletes it in AWS, Anthropic can't recover the data it protects. The lead should therefore settle on one key, and an Owner or Primary Owner adds it under **Encryption keys** on the **Data and privacy** page in claude.ai. Attaching a key to an individual workspace is the Claude Platform procedure, not the Claude Enterprise one.